A firmware team's build assistant kicks off long compiles. The developer notices that the request sent after a lengthy compile gets no cache hit, although the earlier conversation has not changed.

The assistant uses async tools on the Claude Messages API: it answers the build call with `status: "running"`, Claude calls the wait tool, and the application holds that wait call unanswered until the build is done. No request is open in the meantime, and a wait that runs past the prompt cache's lifetime loses the cache.

To keep it, send the previous request again before the cache expires, this time with `max_tokens: 0`. The previous request means the one that Claude answered with the wait call. Some requests can't use `max_tokens: 0`, so check the prompt caching rules for whether this one qualifies before relying on it.